**Q: I only get 20 requesters back for a popular connector. How do I fetch the rest?**

Twenty is the default page size of the Claude API's List Connector Request Requesters endpoint (beta Connectors API, Claude Enterprise organizations only). Two query parameters control paging:

- `limit` sets the page size. It defaults to 20 and accepts values from 1 to 100.
- `page` takes a cursor that points to the next set of results.

The cursor comes from the `next_page` field of the response you just received, which is either a string or null. When it is a string, send it as `page` on your next request. Despite the name, `page` is not a page number: the value is opaque, so pass it back as you got it and don't try to build or parse one.